A courier company's developer is about to write a wrapper that restarts timed agent jobs after failures. Before building it, he should know what self-hosted Claude Managed Agents already does for scheduled deployments, and where it stops.

When a run meets a temporary error, a rate limit for instance, the server tries again every 2 minutes for up to an hour. The company's daily driver-roster agent gets that treatment. Its depot-status agent, which fires every 15 minutes, doesn't: schedules that run more often than hourly receive no retries.

Outages follow a separate rule. If every server is down, only the latest missed run starts afterward, and only when it's less than an hour late. A roster due at 5:00 starts if the servers return at 5:40, and is skipped if they return at 6:30.